**Billing under US-only inference in Claude Enterprise**

US-only inference, the Claude Enterprise setting that keeps inference on US servers, changes how usage is billed. While the setting is on, usage on Claude Opus 4.6, Claude Sonnet 4.6, and later models is billed at 1.1x standard API rates. The setting is available to Claude Enterprise organizations on usage-based plans.